**Worked example: taking a club-planning chat into Goodnotes**

Suppose a student has been planning a new chess club in a conversation with Claude and has added Goodnotes from the Claude marketplace. Goodnotes, whose tagline there is "Turn AI insights into documents", says in its listing that it turns AI conversations into editable Goodnotes files instantly. The student wants two things from the chat: a logo and a schedule for the term.

The logo is an illustration. The listing says that Goodnotes builds custom vector graphics and illustrations from SVG code, which is code that describes a vector image, and logos are among the uses it names. An icon for the club, a freeform drawing or an artistic design would follow the same route, as the listing names those uses too.

The schedule suits a timeline. By the listing's account, Goodnotes generates structured diagrams from Mermaid syntax, a text notation for diagrams, and timelines are one of the types it mentions. Had the student wanted a flowchart of the sign-up steps or a mindmap of event ideas, those are also diagram types that the listing places under Mermaid.

With both items moved from the chat to the page, the work continues in the Goodnotes app. The listing says that text, flowcharts or images brought over this way can be refined, annotated and shared there. The student could refine the logo, annotate the timeline and share both with other members.